# Event Handling in a Flutter App Built on the Zoom Video SDK

The anthropics/knowledge-work-plugins repository on GitHub contains a partner-built Zoom plugin, a Claude plugin for planning, building and debugging Zoom integrations. Its video-sdk skill includes a Flutter example titled "Event Handling Pattern," which covers how an app built on the Zoom Video SDK should receive the SDK's events and act on them. The example rests on two pieces of advice: bind the SDK event listener early, and route events through one reducer or state manager. A reducer or state manager, in this sense, is the single component that takes incoming events and updates the app's state from them.

The pattern itself has three steps. First, the app registers its listener before joining the session or immediately after the join. Second, it maps `EventType` values to handlers, so that each kind of event is tied to the code that deals with it. Third, it keeps the side-effects of those handlers minimal and predictable.

When deciding which handlers to write first, the example names five groups of typical events to prioritize:

- session join and leave;
- user join, leave, video status and audio status;
- share status;
- error events and subscribe-fail events;
- chat and command channel events.

These groups give content to the second step, since they are the events whose `EventType` values most need a handler. They also show what the single reducer or state manager carries: changes to the session, changes to its participants, sharing, failures and messaging all travel along the same route into the app's state.